`prefix` is an optional string query parameter of the List Project Tag Values endpoint in the Claude Admin API. It narrows the results to values that begin with the given text, and the match ignores letter case. The text must be 1 to 256 characters long, so an empty string is not valid. For example:

```
GET /v1/organizations/apps/project_tag_keys/{project_tag_key_id}/values?prefix=fin
```

The endpoint is in beta for eligible Claude Enterprise organizations, within the Admin API for project tags.